**What `because of its settings` tells you**

`because of its settings` is one of two ways the Claude API finishes a 401 message that starts `CORS requests are not allowed for this Organization`. It appears for every setting that blocks browser requests other than a data retention arrangement. The other ending, `because of custom retention settings`, appears only for data retention arrangements, such as zero data retention (ZDR). With either ending, the request has to come from your own back end.